**I've always assumed the Zoom SDK secret should never ship inside the iOS app and that my server should hand out signatures. Does the Zoom plugin for Claude agree?**

It does. The first guardrail in the plugin's iOS Join/Start Pattern example for the Meeting SDK is "Do not put SDK secret in iOS app bundle." The plugin is under `partner-built/zoom-plugin` in the `anthropics/knowledge-work-plugins` GitHub repository.

Both flows in the example get their signature from the backend. When joining as an attendee, the app requests a short-lived signature from the backend as its first step. When starting a meeting as host, the backend provides a role-aware signature along with the host's `ZAK`. The guardrail applies to joining and starting alike.